`POST /api/v2/statements/{handle}/cancel` is the endpoint for cancelling a statement in the Snowflake SQL API v2. The snowflake-api skill's reference in Anthropic's claude-tag-plugins repository describes it as best-effort: the response is `200` whether or not the cancellation took effect. The statement is identified by its handle in the path, and the endpoint accepts one query parameter, `requestId`.